**Briefing: Anthropic's Courses Repository and Its Prompting Tutorial**

**What exists.** The GitHub repository anthropics/courses contains five educational courses from Anthropic. The suggested sequence is:

1. Anthropic API fundamentals
2. Prompt engineering interactive tutorial
3. Real world prompting
4. Prompt evaluations
5. Tool use

**Model.** The Prompt Engineering Interactive Tutorial was written to use Claude 3 Haiku, which its README called Anthropic's "smallest, fastest, and cheapest model". The same README named two other models, Claude 3 Sonnet and Claude 3 Opus, and described both as more intelligent than Haiku, with Opus the most intelligent. The repository's top-level README explains that the courses often favor Claude 3 Haiku to keep API costs down for students, and it says learners may use other Claude models if they prefer.

**Format.** Besides the GitHub version, the tutorial is available on Google Sheets through Anthropic's Claude for Sheets extension. Its README recommends the Sheets version on the grounds that it is more user friendly.

**Where tool use appears.** The subject comes up in two places. The prompting tutorial's appendix, "Beyond Standard Prompting", lists Tool Use between Chaining Prompts and Search & Retrieval. The fifth course in the repository is also called Tool use, and it is described as teaching what is needed to implement tool use successfully in workflows with Claude.